A meeting-notes app has a single callback handler that assumes every approval is a first approval and always inserts a new database row. Then its support team starts sending the approval link to companies that are already connected.

In Linked billing (beta on the Claude API), a connection ties a customer's Claude organization to one of your user profiles so that you can bill them. Sending a customer to approve for a profile that already has a connection is called approving again. The code exchange, where your app trades the approval code for tokens, then depends on the connection's scopes and the newly approved ones:

- `billing:attribution` both times: same connection ID, new access token.
- `billing:attribution offline_access` both times: `invalid_grant`, connection unchanged.
- Different scopes: the earlier connection and its OAuth tokens end, and a new connection gets a new ID.

Branch the handler on these three cases.